Tom manages a handful of flats in Glasgow, and his week has brought a mix of problems: one tenant has no hot water, another's fuse box keeps tripping, and the owner is asking about converting a loft. He wants to know whether a single search tool in Claude handles both urgent faults and large projects.

The Checkatrade plugin for Claude finds local UK tradespeople, and its listing names example jobs at both ends. They include a leaking or dripping tap, a broken boiler, no hot water, a blocked drain or toilet, a burst pipe, faulty wiring, a tripping fuse box, a roof leak or missing tiles, damp, handyman odd jobs, repairs and emergency callouts. Bigger projects are named too: a renovation, loft conversion or extension. Tom gives Claude a UK postcode and describes each job in plain English.